Stretching a free Claude account's capacity across its five-hour reset period comes down to spending it where fresh information matters. Save internet lookups for questions that depend on current data. Think about whether key points would suffice before handing Claude the URL of a long article for complete analysis. In chats that need nothing recent, click "+" and uncheck "Web search", unless you have the new Claude experience, where that toggle doesn't exist. These steps work because web search and web fetch, the URL retrieval feature, both draw on free usage limits.